**I keep scores in one spreadsheet and latency and cost in another while iterating on my Claude app's eval. Is there a standard way to line them up?**

The `/claude-api hillclimb` workflow uses a single status table with one row per round. A row starts with the round number and a one-line description of the change, and round 0 is the baseline. The remaining columns fall into three groups:

- Quality: `test` and `train` scores.
- Performance: `s/turn` (seconds per turn), `out toks` (output tokens) and `tool calls`.
- Cost: `$/run` and `spend`.

```text
| round | change (one line) | test | train | s/turn | out toks | tool calls | $/run | spend |
```

Write it at the top of `narrative.md` after every round and keep it current.